**Can I wait until a Claude conversation jumps way ahead and then drop an extra cache marker somewhere in the middle to rescue the hit?**

A marker at a new position doesn't create a past entry. The lookback in Claude prompt caching can find only entries that earlier requests already wrote. Once a growing conversation pushes your `cache_control` breakpoint 20 or more blocks past the last write, that write is outside the window and gets missed. A late second breakpoint helps only if an existing entry lies within its own 20-position window. Plan ahead instead: add the second breakpoint closer to that position from the start, so a write accumulates there before the large jump makes you need it. You have up to 4 breakpoints to work with.